Tenant approval for Entra SSO (single sign-on) and Outlook Graph access is a one-time step when setting up the Claude Office add-in, and it is given through Azure admin consent URLs. In Claude for Microsoft 365 Install, the plugin listed in the Claude marketplace on claude.com, the command that supplies these URLs is `/consent`.